`CLAUDE_CODE_DISABLE_NESTED_SESSION_ID` is a setting that Claude Code 2.1.317 added for self-hosted runners. Set to `1` on such a runner, it makes a `claude -p` command that runs inside a session use that session's ID and transcript. This is how earlier versions of Claude Code behaved.

```bash
CLAUDE_CODE_DISABLE_NESTED_SESSION_ID=1
```